**Q: I figure swapping in a new AWS key for Claude next quarter is just a settings change. Same as updating any other ARN, yes?**

It isn't. With customer-managed encryption keys (CMEK), putting a key to use is a one-way step. After an AWS KMS key is attached to a Claude Platform workspace, you can neither remove it from that workspace nor replace it with a different key. Claude Enterprise behaves the same way at the organization level once the key is added.

The key also has to stay alive. If it is deleted, Anthropic can't recover the data it protects. Choose a key that you intend to keep, and make sure that the people who manage AWS KMS know Claude data depends on it.